**I use top-level automatic caching, and my requests now end with a one-turn reminder. Will it try to cache the reminder? What if I switch to manual breakpoints?**

Automatic caching in the Claude Messages API skips turn-scoped messages when it picks a breakpoint. These are system messages with `clear_at: "next_user_message"` (beta header `mid-conversation-system-clear-at-2026-08-21`). Once cleared, such a message is never part of a cache key, so a breakpoint on it could never match, and `cache_control` on its blocks is rejected.

With explicit breakpoints, mark the last block of the preceding user turn. In a tool loop, that is the last `tool_result`:

```json
[
  {
    "role": "user",
    "content": [
      {
        "type": "tool_result",
        "tool_use_id": "toolu_01",
        "content": "...",
        "cache_control": { "type": "ephemeral" }
      }
    ]
  },
  {
    "role": "system",
    "clear_at": "next_user_message",
    "content": "Summarize findings before editing."
  }
]
```